Reading through the Brand Voice plugin before adopting it, the owner of a children's bookshop chain finds a table of traits and doubts that it describes her business. It lists pairs such as Confident versus Arrogant, Direct versus Blunt or aggressive, Data-driven versus Dry or academic, and Innovative versus Hype-driven. She need not adopt them. That "We Are / We Are Not" table, in the voice-constant-tone-flexes reference of Tribe AI's plugin for Claude Cowork, is only an illustrative example of the structure, which pairs each brand trait with a boundary never to cross. The brand-voice-enforcement skill tells Claude to use the table from the user's own brand guidelines during enforcement. Her content would be checked against the pairs in her own guidelines, not against the sample ones.